# Support reply: "I saved the plugin in claude.ai, but the team still gets the old version"

*An internal reply from a platform engineer at a Claude Enterprise organization to an administrator.*

Thanks for the report about Sales Toolkit. I fetched the plugin through the Plugins API with the Python SDK, using an Enterprise Admin API key that has the `read:plugins` scope:

```python
client = anthropic.Anthropic()

plugin = client.organization.plugins.retrieve("plugin_01Hq3vX8kZcN2mB7pR4tY9wL")

print(f"id: {plugin.id}")
print(f"name: {plugin.name}")
print(f"served_version_id: {plugin.served_version_id}")
```

The served version, meaning the one members receive, is the same as last week. Our release script explains why. It sends `POST /v1/organizations/plugins/{plugin_id}` after every run, even when the version it names is the one already served.

That request looked harmless, but the plugin was unpinned the first time it ran. The call pinned it, so new uploads are no longer served automatically, and a pin cannot be removed through the API or in claude.ai.

Later runs left no trace that you could have noticed. For a pinned plugin with no version waiting, naming the served version changes no field, records no event and does not check that version's content scan. Each run still marks the pin as set through the API, and no field displays this.

An API-set pin is what holds your saves back: while it stands, saving in claude.ai does not move the served version. That ends when someone chooses a version in claude.ai, or when a publish into the plugin goes through. The plugin remains pinned after either event.

Please choose the version you want in claude.ai. I am changing the script so that it stops re-sending the served version, since its next successful call would set the pin through the API again.